**Q: I thought Claude Code was strictly an interactive chat in the terminal. So it's no use in a shell script?**

It works in scripts too. The `-p` flag runs Claude Code non-interactively, which makes it usable in CI, in pre-commit hooks, or for batch processing. You give the prompt as an argument, and you can pipe input in from another command:

```bash
git log --oneline -20 | claude -p "summarize these recent commits"
```

Here `git log` produces the last 20 commits in one-line form, the pipe passes them to Claude, and the prompt asks for a summary of them.